A franchise-training platform written in TypeScript is about to bump its Claude SDK. Its admin page has a "remove" button wired to this call:

```typescript
client.beta.skills.delete()
```

A reviewer asks what exactly that button will erase after the upgrade, since each Skill has a long history of versions.

From TypeScript SDK 0.122.0, released August 27, 2026, `client.beta.skills.delete()` removes a Skill along with every one of its versions. That release also dropped the `skills-2025-10-02` beta header from `client.beta.skills`, which then returned the same shapes as `client.skills`. Python 1.2.0, Go 1.68.0, Java 2.59.0, Ruby 1.67.0, and C# 12.44.0 made the same changes.

The team should word the button's confirmation to say that all versions go too, and update parsing to the `client.skills` shapes. Requests that still include the `skills-2025-10-02` header keep receiving the beta shapes.